**A domain entry or credential that "isn't found" under a Bundle**

A script that reads a domain entry from one Claude Tag Bundle and then uses its ID in a path naming a second Bundle gets `404`, although the ID is valid. The Claude Tag API (beta, Claude Enterprise organizations) answers that way whenever the path's Bundle doesn't hold the entry, and Bundle credentials follow the identical rule. The values to verify against the Bundle are `{domain_id}`, which starts with `apr_`, and `{credential_id}`, which starts with `apc_`.